**Limiting Claude to a docs site and a wiki**

Suppose Claude should browse only a documentation site and a wiki, including the wiki's subdomains, in Claude Desktop on third-party (3P). Three keys are needed: one to enable the built-in browser, one to close all sites by default, and one to list the exceptions. As JSON for the Linux managed file or a bootstrap server, they look like this:

```json
{"builtinBrowserEnabled": true, "builtinBrowserDefaultDomainPolicy": "block", "builtinBrowserAllowedDomains": ["docs.example.com", "wiki.example.com", "*.wiki.example.com"]}
```

The `block` value of `builtinBrowserDefaultDomainPolicy` closes the other sites to Claude, and `builtinBrowserAllowedDomains` holds the permitted ones.